**The `tool_use` and `tool_result` pair for untrusted files**

A `tool_use` block records a tool call in an `assistant` message, and a `tool_result` block in the following `user` message holds what the call returned. An application on the Claude API can append this pair itself to deliver a file that the user wouldn't expect Claude to trust, when the file is loaded or changes. The pair goes after the next user message, with the file's text inside the `tool_result` block. The alternative is to tell Claude to read the file with a tool and to leave the file's text out of that instruction.